**Review comments on a Claude Tag Terraform pull request**

The pull request edits Claude Tag resources from Anthropic's Terraform provider. These resources set Claude's behavior in Slack through the Claude Tag API, a beta for Claude Enterprise organizations. It contains two changes.

*Change 1: pointing the incidents resource at another channel*

```diff
 resource "anthropic_beta_claude_tag_slack_channel" "incidents" {
   slack = {
     workspace_id = "T01ABCD2EFG"
-    channel_id   = "C0123456789"
+    channel_id   = "C0987654321"
   }

   settings = {
     enabled = true
   }
 }
```

Reviewer: The shape is valid. This resource sets a channel up in Claude Tag and manages its settings, `slack` takes Slack's own IDs, and `enabled = true` turns Claude on. The edit itself has to be reverted, though. Swapping the channel in `slack` triggers a channel replacement. With deletion protection turned off, `C0123456789` would be removed and its sessions and memory deleted, with no way to undo it. Give the second channel its own resource, after looking it up with the Claude Tag API to see whether it's already set up.

*Change 2: deleting the workspace resource to switch Claude off*

```diff
-resource "anthropic_beta_claude_tag_slack_workspace" "main" {
-  id = data.anthropic_beta_claude_tag_slack_workspace.main.id
-
-  settings = {
-    enabled = true
-  }
-}
```

Reviewer: This won't achieve what the description says. Destroying a workspace resource leaves the Slack workspace and its Claude Tag settings as they are. The `enabled = true` value that turns Claude on in channels without their own value is one of those settings, so it would remain. To alter a workspace setting, keep the resource and edit `settings`.